When several sub-agent calls each return a long report, a reader needs to see where one ends and which document it describes. In the Claude Cookbook recipe "Using Haiku as a sub-agent", published March 13, 2024, the Claude Haiku 5.5 results for Apple's 2023 financial year appear one after another, with the Q3 block closing just before the Q2 block opens. Every block of extracted data is tied to its quarter by an enclosing XML tag with a quarter label, such as `<info quarter="Q3">...</info>`.